A large set of Claude requests that can be handled asynchronously can be run at half the standard token price. Both sides of the bill are reduced, input and output alike. Claude Opus 5.6, normally $4 per million input tokens and $20 per million output tokens, drops to $2 and $10. The feature that provides this 50 percent discount for high-volume asynchronous work is the Batch API.